**Q: My Zoom Virtual Agent integration needs to open links, and a teammate told me to stay away from the old command for that. What are my options?**

There are three preferred URL launch patterns, according to the virtual-agent skill in the partner-built Zoom plugin for Claude:

- DOM anchor links with `target="_blank"`.
- `window.open()`, called in a JavaScript context.
- Native URL interception in WebView delegates, where the native side of the app catches the URL.

The old command your teammate most likely means is `openURL`. The skill's versioning and drift reference says that the `openURL` command JSON payload is marked deprecated in 2024 sample code comments, and it presents the three patterns above as the preferred ways to launch a URL in a Zoom Virtual Agent integration.